**A teammate says hooking MCP servers to Managed Agents only works on the direct Claude API. True?**

No, it is offered more widely than that. The MCP connector for Claude Managed Agents, which connects Model Context Protocol servers to an agent, is available on four platforms: the Claude API, Amazon Bedrock, Claude Platform on AWS, and Claude Models on Google Cloud (Anthropic managed). Its status is beta on all four, and the beta header is `managed-agents-2026-04-01`. One platform needs extra care. On Amazon Bedrock, AgentCore Gateways replace MCP server URLs and the default permission policy is different, so a configuration written for the Claude API doesn't carry over unchanged.